Finding usage that lacks a value for a project tag, such as `cost_code`, takes a filter with nothing after the equals sign: `tags[claude_project][cost_code][]=`. SDK and `ant` CLI callers pass an empty string for the same result. A key that the organization never created behaves differently in these Usage and Cost Analytics API filters: naming a value yields no matches, and the empty entry matches everything. Claude Platform offers project tag reporting in beta under `analytics-usage-cost-2026-08-24`.